**Getting library documentation ordered by relevance in Claude Code**

When a Claude Code user has a question about a particular library, the Context7 plugin can fetch that library's documentation ranked according to how relevant it is to the question. The retrieval targets a specific library, and the user's own question sets the order of the results. Of the two tools described in the README of this Upstash-maintained plugin, the one responsible for the ranked retrieval is named `query-docs`.